**Briefing for a product manager: reading the weekly tagging report**

Our review-tagging job sends customer reviews to Claude through the Message Batches API, which handles many Messages requests asynchronously as one Message Batch. When a batch finishes processing, every request in it has exactly one of four result types, and the weekly report has a column for each.

**`succeeded`.** The request worked, and the result includes the message that Claude produced.

**`errored`.** The request ran into an error and produced no message. We are not billed for it.

**`canceled`.** Someone canceled the batch before this review could be sent to the model. There is no charge. A number in this column points to a user's action, so ask who stopped the job.

**`expired`.** The batch has a 24-hour expiration, and it arrived before this review could be sent to the model. There is no charge here either.

For budgeting, this means that three of the four columns add nothing to the bill, although each entry in them is a review that still has no tags.

The first column needs a caveat. The job uses structured outputs, where we supply a schema describing the form that the answer should take. In rare cases a `succeeded` result might not match that schema, so the engineers check the message's stop reason, the field that records why the response ended, before accepting the tags. On models later than Claude 5.5, a stop reason can signal that such a mismatch happened. The count of reviews tagged can therefore be slightly lower than the `succeeded` count.